**The overview page in the launch-your-agent skill**

`launch-your-agent` is a Claude Code skill, published in the anthropics/launch-your-agent repository as an unmaintained reference implementation, that helps a technical founder build an agent on Claude Managed Agents (CMA). One thing it generates is an HTML overview page for that agent, and the repository's CLAUDE.md project file records how the page should look and how it is maintained.

The page is describe-only, yet it is styled as a live schema. In place of documentation cards, it shows a warm-light schematic whose nodes run from the trigger, to the worker inside its environment, to output and grading. A run-log lane and a version rail accompany those nodes. The project wants the page to stay skimmable, so never-dos and prose about the audience are kept off it. Live observability of the agent remains the job of the Console.

Structure and styling are separate files. The styles live in a sibling file, `overview.css`, which the HTML links to and never inlines, and the skill copies that stylesheet into the generated `my-agent/` folder a single time. The HTML is likewise written only once. From then on it is edited in place: whenever a field in the build sheet changes (the repository includes an example at `ui/build-sheet.example.json`), the slot on the page that corresponds to that field is updated.

At the end of a build the page serves as the closing interface. It is reopened in the browser, showing the run log, the verdicts, the schedule and links to the Console.